Downstream services behind the Claude Tag sample gateway never receive the Claude Tag identity token. What they get instead is a downstream credential, which the gateway reads from an environment variable and injects into the forwarded request. This proxying applies to requests at `/services/{name}/...` bound for services that the config maps, and it is how the gateway in the `anthropics/claude-tag-wif-gateway-sample` repository reaches those services.